Forty dollars is what the owner of a pottery-class booking site agreed to spend on an agent run, so the developer typed `"40"` into the spending limit of the request. That value means forty cents. In Claude Managed Agents (beta header `managed-agents-2026-04-01`), a session budget states its cap in `max_list_cost.amount`, and that field counts minor currency units, which for USD, the only accepted currency, are cents. The value is also a quoted integer string, with no decimal point. A $40.00 cap is therefore `"4000"`, and a $25.00 cap is `"2500"`. The corrected fragment for the raw HTTP body of `POST https://api.anthropic.com/v1/sessions` reads:

```json
"budget": {
  "type": "limit",
  "max_list_cost": { "amount": "4000", "currency": "USD" }
}
```